# Study Notes: What Is Actually Protected?

Both the design patent branch and the trade secret mode of the infringement-triage skill (ip-legal plugin, Anthropic's claude-for-legal repository) include flags about the boundary of the asserted right. These notes collect them.

**Design patents: three limits on scope**

*Claimed versus unclaimed.* A design patent's drawings use solid lines for the features being claimed. Broken lines depict environmental context that is not claimed. Claude is asked to flag whether the alleged copying lies in solid-line or broken-line territory.

*Ornamental versus functional.* The skill has Claude walk through the features and mark those that look functional, and so unprotected, apart from those that look ornamental.

*Prior art.* Infringement is tested by the ordinary observer, who compares designs while "familiar with the prior art." A more crowded prior-art field therefore means a narrower patented design, and the triage reports both the known prior art and the gaps.

Alongside these limits come a §289 damages flag and a trade dress cross-flag. Infringement itself is not assessed, and work past the first pass is routed to a design patent specialist because such litigation is a subspecialty.

**Trade secrets: two tests and a note on combinations**

*Not generally known.* The relevant audiences are the public and others in the industry who can obtain economic value from disclosure.

*Value from secrecy.* The information needs independent economic value, which may be actual or potential, and that value must derive from its not being generally known.

*Combinations and compilations.* Public elements put together can still amount to a trade secret. The skill relies on *Altavion v. Konica Minolta* and the Restatement view for this point.